**Q: What header do I send so that a retried "create Bundle" call in the Claude Tag API gets deduplicated? I assumed `Idempotency-Key`.**

That header won't help, because no endpoint in the Claude Tag API accepts an `Idempotency-Key`. The API, which manages Claude Tag in Slack, is in beta and open only to Claude Enterprise organizations. Bundle creation is its only change that is unsafe to send twice: a second create request produces a second Bundle.

Handle the uncertain cases yourself. After a timeout or a `5xx` on the create request, pause briefly, list your Bundles, and resend only if the new one isn't there. A duplicate is awkward to remove, since deleting a Bundle is a task that stays in claude.ai.